An `allowed_domains` or `blocked_domains` list on a Claude Managed Agents web tool cannot be empty. Sending `[]` for `web_search` or `web_fetch` is rejected with a 400 `invalid_request_error`. To state that the field imposes no restriction, leave it out of the tool's `configs` entry or set it to `null`. This entry omits both fields:

```json
{
  "type": "web_search",
  "name": "web_search",
  "enabled": true
}
```